**Under zero data retention, which kinds of Claude Tag API changes go through and which get refused?**

The split follows the HTTP method. For an organization with a restricted compliance configuration, such as zero data retention, the Claude Tag API refuses every `POST` request with status `403` and the code `compliance_configuration_restricted`. That includes a `POST` that does nothing except clear a value.

`DELETE` requests are still accepted. Such an organization can even remove a Slack channel while Claude is on in it, which other organizations can't do. To find out what your organization is able to change, ask your Anthropic account team. The API itself is a beta that only Claude Enterprise organizations can use.